**Skip all approvals in Claude Desktop 20.10192.0 to 20.12914.0**

In Claude Desktop 20.10192.0 to 20.12914.0 on third-party (3P), **Skip all approvals** lets a task use most sites through the Claude in Chrome extension without asking only if both conditions hold:

* `autoModeEnabled` is `true`
* The task's model supports Auto mode

Otherwise, Claude asks in such a task until February 16, 2027, when Claude Code's built-in safety check ends for all organizations. After that date, Claude uses most sites without asking. Sites that Anthropic rates as high-risk still prompt before each action, and blocked sites remain unusable.